A genealogy hobby site wants its members to say yes or no before the family-history agent goes looking online. The developer's workaround is a system prompt line that reads "ask before you search," and he would prefer something that the platform handles.

Claude Managed Agents has permission policies, which can require approval before an agent searches or fetches. He can use one for the `web_search` and `web_fetch` tools in place of the prompt instruction.

On his self-hosted Claude Managed Agents server, the tools must first be on, since both are off by default:

```yaml
web_tools:
  enabled: true
```

The change has to be applied, and the inference provider must support the tools. An approval step is useful here because queries and URLs can carry session text to the provider's search service and to the sites read, and each fetch adds a model request that the provider bills.